**Claude Code Action v1.0: what changed from v0.x**

Claude Code Action is a general-purpose Claude Code action for GitHub pull requests and issues that can answer questions and implement code changes. Its repository, anthropics/claude-code-action, holds a migration guide at `docs/migration-guide.md` for users moving from v0.x to v1.0. According to that guide, the new version brings intelligent mode detection and simplified configuration, and it stays backward compatible for most use cases.

The guide names three key improvements. The first is automatic mode detection, which ends manual `mode` configuration. The second is simplified configuration through two unified inputs, `prompt` and `claude_args`. The third is better SDK alignment, meaning closer integration with the Claude Code CLI.

The first improvement explains why the `mode` input is deprecated. A v0.x workflow declared its own mode, with values such as "tag" for workflows that answer @claude mentions and "agent" for automation. In v1.0 the action chooses the mode itself from the context, so a line like the following has no replacement input:

```yaml
mode: "agent"
```

The second improvement shows in the way task text is supplied. Two deprecated v0.x inputs give way to the single `prompt` input, but on different terms. For `direct_prompt`, `prompt` is a direct drop-in replacement. For `override_prompt`, `prompt` also takes over, and the guide's note is to use GitHub context variables instead. These are expressions such as `${{ github.repository }}` and `${{ github.event.pull_request.number }}`.

The guide files the deprecation of `mode`, `direct_prompt` and `override_prompt` under breaking changes.